The Auth0 plugin is an entry in the Claude plugin marketplace, found at claude.com/marketplace/plugins/auth0. Its listing sums it up as "Essential Auth0 skills including quickstarts, migration from other providers, and Multi-Factor Authentication (MFA)." That description names three areas the plugin's skills cover: quickstarts for getting going with Auth0, help with moving to Auth0 from a different provider, and MFA.